**Q: My revenue is up, but almost all of it comes from one product. I suspect that's shakier than it looks. Does growth-pulse in Anthropic's Small Business plugin see it the same way?**

It does. According to the skill, one product carrying the whole trend means the growth is more fragile than the total suggests. Claude is told to watch for two other patterns that a healthy-looking total can hide. Customer sentiment dropping while revenue holds is, in the skill's words, "the early warning that shows up in revenue two months later." And a stage where the sales funnel drops off sharply is usually worth more than any new campaign.